**Ran `cargo add anthropic`. Is that the whole install?**

One more command is needed. The Anthropic Rust SDK is async, and its installation adds the Tokio runtime next to the SDK itself. The full setup is these two lines:

```bash
cargo add anthropic
cargo add tokio --features macros,rt-multi-thread
```

The first adds the library that talks to the Claude API. The second adds Tokio with two features switched on, `macros` and `rt-multi-thread`. With both in place you can write a `#[tokio::main] async fn main()` and await calls to Claude inside it. You need Rust 1.94.1 or newer, and the SDK is in beta, so minor releases before 1.0 can break compatibility.